**Q: How does a runner started by my Claude Code `spawn-runner` hook authenticate? Can I hand it the path the hook gets?**

Pass the contents, not the path. In self-hosted environments (public beta on Team and Enterprise plans), the orchestrator gives the hook `CLAUDE_RUNNER_WORK_ORDER_FILE`, the path of a temp file holding a signed work-order JWT. The orchestrator deletes that file after the hook exits, so copy the JWT into the workload you submit, for example as a Kubernetes Secret on the spawned Job. Never log the file's contents.

The new runner registers with the work order in place of the environment secret, in either of two ways: point `--environment-secret-file` at a file containing the JWT, or set `SELF_HOSTED_RUNNER_ENVIRONMENT_SECRET` to the JWT value.